After testing a dozen model and effort combinations for her tutoring agent on the Claude API, Aiko is crossing out poor options by eye and keeps second-guessing herself.

A Pareto frontier automates the cut: it keeps the configurations that score better than everything cheaper. The Claude Cookbook notebook "Cost Optimization on the Claude API" (August 9, 2026) computes it in Python. Each configuration becomes a point `p` in the list `pts`, where `p["m"]` is the mean pass count over its trials and `p["c"]` is the mean cost per 10,000 tasks. The points are sorted cheapest first, and one is marked only if it raises the best mean pass seen so far:

```python
best = -1
for p in sorted(pts, key=lambda p: p["c"]):
    p["front"], best = p["m"] > best, max(best, p["m"])
```

Because the comparison is strict, a costlier configuration that merely ties is left off. Aiko should average enough trials for the ordering to hold steady.